A graduate student watches a friend use a new, still-evolving Claude feature and goes looking for it in his own account. He can't find it anywhere and wonders whether something is wrong with his login.

A likely explanation is his plan. Claude features in beta or research preview, which Anthropic offers before general availability, are not available on every plan; availability varies. To confirm, he should open the Claude Help Center article "Available beta and research preview features", find the feature in its table, and click the feature's name. The linked article for that feature states which plans support it. Comparing that with his own plan tells him whether the feature should appear in his account.